Prompt caching on the Claude API is a prefix match, so a difference between two requests invalidates everything after it, and its position matters. A `max_tokens: 0` warm-up that cannot send the live requests' thinking configuration differs from them wherever the model renders that configuration. No per-model statement of this location is available, which leaves the warm-up's benefit uncertain. The traffic affected is extended thinking, `thinking.type: "enabled"`, accepted only by Claude Mythos Preview and by Claude 4.6 and earlier models.